Claude API rate limits for Claude Sonnet 4 and Claude Opus 4 were both raised in July 2025. The Claude Sonnet 4 increase came on July 17, 2025, and the Claude Opus 4 increase on July 24, 2025. For customers with usage tier 1–4 rate limits, each change applied to the account immediately and required no action.